**Q: We have access to a frontier Claude tier above the one we'd normally treat as the top. What role should it play when the goal is cutting cost?**

Where such a tier exists, treat it as a quality probe that sits outside the model × effort grid as an extension, instead of a candidate for cheapest configuration. It has repeatedly priced above the default top row's medium-effort cell, and in one measured migration it cost about 7× the eventual winner. That isn't a permanent exclusion. A cost-plausibility screen, which projects what each tier's low-effort cell would cost, decides the question for each workload. The screen is deliberately one-sided: when the evidence leaves doubt, the tier stays in the grid.